A travel booking company's nightly Java job fetches a multi-page Claude cost breakdown by project, then a total. The developer wants to know whether both describe the same data.

Each response from the Usage and Cost Analytics API (project reporting is in beta, header `analytics-usage-cost-2026-08-24`) carries `data_refreshed_at` beside `data`. Java and PHP spell the timestamp `dataRefreshedAt`. C# and Go use `DataRefreshedAt`, beside `Data`. If the report's timestamp differs from the total's, the data was refreshed between the requests, and the job should send both again.

Matching timestamps don't rule out every change. Results can change between pages, and every page of a report repeats the first page's timestamp, so comparing pages reveals nothing. If the timestamps match, all pages and all unassigned rows were counted, and the sums still differ by more than rounding, the job should resend both requests.